When a token count request to the Claude API fails, the failure may be one of the general HTTP errors that any method can return, or one of the specific codes listed for `POST /v1/messages/count_tokens`. Code that needs to identify a specific one, for example `media_processing_failed`, looks inside the response body. The code is nested under `error`, then `details`, at the path `error.details.error_code`.